Grading criteria kept in a TypeScript string can go straight to a Claude Managed Agents (beta) session. Wrap the string as `{ type: "text", content: STARTER_RUBRIC }`, add a sentence that says what to produce, and optionally set an iteration limit, which is 5 below. Together these form a `user.define_outcome` event, placed in the `events` array of `client.beta.sessions.events.send()`. No `user.message` accompanies it at kickoff.

```typescript
const STARTER_RUBRIC = `# Report rubric - starter, tune the criteria
- Includes a summary table with one row per competitor
- No placeholder text, TODOs, or empty sections remain
`;

await client.beta.sessions.events.send(session.id, {
  events: [
    {
      type: "user.define_outcome",
      description: "Write a competitor-pricing report as report.md",
      rubric: { type: "text", content: STARTER_RUBRIC },
      max_iterations: 5,
    },
  ],
});
```